# Textbook passage: four kinds of uncertainty in Claude's image answers

An answer about a picture can be unreliable for different reasons, and each reason calls for a different response. The limitations below belong to Claude's vision feature, and Claude Opus 5.6 on the Messages API serves as the example.

**The input is weak.** Claude Opus 5.6 might hallucinate or make mistakes on low-quality images, rotated images, and very small ones under 200 pixels. A 150-pixel thumbnail of a road sign falls in that range. The developer can reduce this risk by supplying images that are clear and not too blurry or pixelated.

**The answer is an estimate.** Counts are approximate. Asked how many birds appear in a flock, Claude Opus 5.6 might be off, and large numbers of small objects are the hardest case.

**The question cannot be settled.** Whether an image was made by AI is something Claude Opus 5.6 cannot determine. It might respond incorrectly when asked, so it should not serve as a detector of fake or synthetic pictures.

**The task is beyond the design.** In healthcare, general medical images are within what Claude Opus 5.6 can analyze. Complex diagnostic scans such as CTs and MRIs are not something it is designed to interpret. Its output on any medical image does not stand in for professional medical advice or diagnosis.

All four cases share one operating rule. Image interpretations should always be carefully reviewed and verified, with extra attention where the stakes are high. A task that requires perfect precision, or that involves sensitive image analysis, needs a human overseeing the result.